**Publishing standing consent for MCP webhooks**

A gateway or integration platform handling many webhook subscriptions can avoid answering challenge POSTs by announcing its consent in advance. The MCP Events extension (SEP-3415, Final, created 2026-10-05) treats control of the `https` origin as proof of intent, so the receiver lists the path prefixes that take deliveries:

```json
{"receivers": ["/hooks/"]}
```

This works only for receivers that can publish same-origin static content; others use the handshake, an allowlist or out-of-band verification. The file is served at `/.well-known/mcp-webhook-receiver.json`.